`local proxy` is one of the checks that the `doctor` diagnostic command runs on a Claude Enterprise MCP tunnel client. When it fails, read the proxy's logs and look up the error there among the proxy errors. Docker Compose installs need one more check: open `config/tunnel-client.yaml` and confirm that `proxy.url` is set to `http://mcp-proxy:8080`.